Claude Platform on AWS leaves both Mythos models out of its progress updates support: neither Claude Mythos 5.2 nor Claude Mythos 5.1 is listed there. Progress updates are the notes that Claude writes between tool calls about its findings and next step. On this platform, the Messages API beta applies to Claude Fable 5.2, Claude Fable 5.1, Claude Fable 5, Claude Opus 5.6, Claude Opus 5.5, Claude Sonnet 5.6 and Claude Sonnet 5.5, and each request sends `thinking-display-updates-2026-08-18`.